# Worked example: how a policy-monitor sweep ends

This walkthrough follows the closing steps of a sweep by `policy-monitor`, a skill in the privacy-legal plugin of Anthropic's claude-for-legal repository. A sweep compares saved outputs with the privacy policy and reports drift findings, the points where practice and policy diverge. Suppose that one run produces 12 of them.

**The findings arrive as drafts.** Take the skill's own illustration: the policy says "we collect name, email, and payment information," while a privacy impact assessment (PIA) approved collecting location data. The report supplies suggested language and flags the decision. The policy document itself is left untouched, since each change needs a human's review and approval.

**The count triggers an offer.** Twelve is above the threshold of about 10 findings, so the skill directs Claude to offer a dashboard. The offer is shaped around counts by severity, counts by surface (policy clause, PIA, data processing agreement or DPA, triage), and a sortable grid of findings showing the source artifact and recommended remediation. With fewer findings, the user could still get the offer by asking.

**The sweep date moves forward.** The run updates the **Last policy sweep** entry, found under `## Outputs` in `~/.claude/plugins/config/claude-for-legal/privacy-legal/CLAUDE.md`. The next sweep therefore looks only at new files.

**A decision tree closes the output.** Claude is told to end with the next-steps tree from that same `## Outputs` section. Its defaults are draft the X, escalate, get more facts, watch and wait, and something else, but they are not fixed and should be adapted to these particular findings. The lawyer chooses the branch.